# Bug write-up: partial text saved as a finished answer

**Setup (hypothetical).** A Python service streams replies from `claude-opus-5-6` on the Claude API with server-side fallback, the beta feature (header `server-side-fallback-2026-07-01`) that retries a refused request on another model in the same call. It collects the text and stores it.

**Symptom.** A few stored replies were fragments that should never have been kept.

**Cause.** The loop treated the end of the stream as success. Server-side fallback does not promise an answer, and a stream can still finish in a refusal. That outcome is reported in the stop reason on `message_delta`, an event the service ignored.

**Fix.** The loop now handles four event types, where `stream` is the result of the streaming call to `client.beta.messages.create`:

```python
model = None
parts = []
for event in stream:
    match event.type:
        case "message_start":
            model = event.message.model
        case "content_block_start":
            block = event.content_block
            if block.type == "fallback":
                model = block.to.model
        case "content_block_delta":
            delta = event.delta
            if delta.type == "text_delta":
                parts.append(delta.text)
        case "message_delta":
            if event.delta.stop_reason == "refusal":
                parts = []
            print(model, event.delta.stop_reason)
```

A stop reason of `refusal` means that no model answered, so `parts` is emptied. The `model` variable begins with the ID from `message_start` and takes the value of `to.model` at each `fallback` block, the content block that marks a handover.

**A rejected alternative.** One proposal was to empty `parts` on every `fallback` block. That would cut the beginning off valid answers, because the fallback model continues from the text that has already streamed. Text received before a handover is kept unless the final stop reason is `refusal`.